**`group.service_tier` in Get Token Usage By Dimension**

`group.service_tier` reports the service tier at which a row's usage was served, in responses from the Claude API's beta endpoint `GET /v1/organizations/analytics/usage`. Its possible values are `batch`, `flex`, `flex_discount`, `priority`, `priority_on_demand` and `standard`. The field is populated only when `service_tier` appears in `group_by[]`. Even then, it is null for usage that has no service tier, such as code execution. The endpoint is unavailable to organizations with HIPAA readiness enabled.

```bash
curl -G https://api.anthropic.com/v1/organizations/analytics/usage \
    -H 'anthropic-version: 2026-10-21' \
    -H 'anthropic-beta: analytics-usage-cost-2026-08-24' \
    -H "Authorization: Bearer $ANTHROPIC_API_KEY" \
    -d 'starting_at=2026-09-01T00:00:00Z' \
    -d 'group_by[]=service_tier'
```